Actions such as booking a trip, adding a calendar event or sending an email may need the user's agreement. In a workflow spanning several Model Context Protocol (MCP) servers, that agreement can be sought from two sides. The AI application asks for approval where necessary before an action goes ahead. A server can also put the question to the user, as a Travel Server does to confirm a booking made with its `bookVacation` tool, through the mechanism named elicitation.